About 24 credits per edit at 2K is the price the QuickDesign skill gives for avoiding a visible state break at a cut. The break happens when a segment's required state significantly contradicts the source reference image, for instance an empty mouth where the source shows a crystal, and the written action is left to fight the picture and loses. The remedy in the skill's narrative-arc reference is a new reference image matching the needed state, generated for that segment only with nano-banana-2.